**I mostly work in Claude Code and claude.ai, and I just heard about thinking blocks getting rejected for changed history. Should I be fixing something?**

There's nothing for you to change. What you heard about is the prefix check on Claude Platform. It applies when a request sends thinking blocks back to a model with preserved thinking, such as Claude Opus 5.6, and it fails if `system`, `tools`, or an earlier message changed after a block was produced.

When Claude Code, claude.ai, or Claude Managed Agents manages your conversation history, no change is needed on your side. The same holds if you call no model with preserved thinking at all. Code of your own that assembles requests to those models is a separate case and should be append-only.